**I assumed an AI spreadsheet would just be a table of typed-in numbers. Can Claude build an Excel model that really calculates?**

It can. With file creation, Claude builds Excel models that do their own calculating. Three typical requests are a financial forecast with working formulas, a budget tracker with automatic calculations, and an analysis of sales data.

For example, you could ask Claude for an Excel budget tracker that totals spending by category automatically, or upload your sales data and ask for an Excel analysis of it. Claude returns the workbook to you for further edits, and when you're finished iterating you can download it or open it in Google Drive.